**Counting refusals without counting one twice**

Counting every idle event that mentions a refusal can overstate the total in Claude Managed Agents with async tools (beta header `managed-agents-2026-04-01`). One refusal can reappear across several idle events until the next model request is made. It is reported when the thread idles with a call waiting for your answer, whether or not the refusal supplied a category or an explanation. That event has the reason `requires_action`, and the report is in its `stop_details` field.